A sales enablement lead named Tomás is writing training notes for new hires. Before he recommends an automated way to draft customer strategy documents, he wants to know what work happens between the request and the finished plan.

The `generate-account-plan` command in the Common Room plugin, a partner-built plugin in Anthropic's `anthropics/knowledge-work-plugins` repository, lays the work out as five steps for Claude:

1. Full account research, which produces a complete account overview.
2. Stakeholder mapping, which classifies the top contacts at the company.
3. Engagement analysis, which looks for trends in recent activity.
4. Web search, which is supplementary and is skipped when Common Room data is rich.
5. Synthesis, which combines all the data into a structured account plan.

Tomás can teach it as up to four gathering steps followed by one step that assembles the results.